**Getting more current answers from Claude**

More up-to-date and more relevant responses were the goal Anthropic named when it gave Claude the ability to search the internet. The company made that capability public on March 20, 2025, telling users, "You can now use Claude to search the internet to provide more up-to-date and relevant responses." The capability is called web search, and the model that launched with it was Claude 3.7 Sonnet.